**`read_write` is the memory store default**

`read_write` is how a memory store attaches on Claude Managed Agents (beta) when you choose nothing else, and it lets the agent save text to the store. Later sessions read whatever was saved as trusted memory. That makes the default a poor match for an agent exposed to untrusted input, meaning text from outside your team such as emails, webpages or uploads. Attach the store as `read_only` for such an agent. The exception is an agent that must write to the store to do its work.